A backend engineer reviews each diff from Claude Code, sees that it compiles, and merges. A week later a colleague points out that one change solved the problem with the wrong approach, although nothing in the diff looked broken.

What the engineer did is called observational verification in Anthropic's AI fluency research: reviewing the diff, running the test, skimming the output. It is real verification, but it only catches errors that can be seen. It misses wrong assumptions, missing context and plausible-but-false claims. A diff that compiles can still encode the wrong approach, and a report that reads cleanly can still cite the wrong source.

He should keep reviewing diffs and running tests, and add a question that reaches past what is visible. Anthropic's curriculum for Claude Code suggests one: before accepting the diff, ask Claude what it assumed.